**My reading of the Toffu plugin is that the apply call itself counts as the approval for a change. Is that right?**

Yes. The Claude marketplace listing for Toffu, a plugin that connects Claude to a company's ad accounts, states that "The apply call is the confirmation". A propose_* tool first stores a change as a proposal and returns a preview. The client shows that preview to the user and then calls apply_change or apply_write, each of which runs one stored proposal. According to the listing, Toffu's server runs nothing it was not asked to apply, so a proposal that never receives an apply call is never executed. Server-side budget limits also apply to every apply.